Setting `tool_choice` to `{"type": "tool", "name": "advisor"}` makes a Messages API request call the advisor tool, the beta Claude API feature (beta header `advisor-tool-2026-03-01`) through which a faster executor model consults a higher-intelligence advisor model. The Java and PHP SDKs spell the parameter `toolChoice`, while C# and Go spell it `ToolChoice`.

```json
{"tool_choice": {"type": "tool", "name": "advisor"}}
```

Two situations produce a `400 invalid_request_error`: an executor model that rejects forced tool use, and a request with manual extended thinking (`thinking: {type: "enabled"}`) instead of adaptive thinking.